**I'm writing a Python helper that builds image blocks for Claude. Can one dict shape cover both encoded images and links?**

Give the helper two branches. In Anthropic's Python vision example for the Messages API, the `source` object (the part of an image block that says how the image is supplied) has different keys in the two cases:

```python
base64_source = {
    "type": "base64",
    "media_type": "image/jpeg",
    "data": image_data,
}

url_source = {
    "type": "url",
    "url": "https://platform.claude.com/docs/images/vision-example.jpg",
}
```

The `base64` form has three fields: `type`, `media_type` and `data`, where `image_data` is the base64-encoded image as a string. The `url` form has two, `type` and `url`, with no `media_type` and no `data`. The wrapper is what both share: `{"type": "image", "source": ...}`.